`subagentStatusLine` was a setting in Claude Code, Anthropic's agentic coding tool, and version 2.1.323 removed it. Since that release, subagent rows always use the default look. The removal does not break existing configuration: a settings file that still holds the `subagentStatusLine` key loads as it did before, although the key no longer changes how the rows for subagents appear.